**Q: Claude Code won't accept options for a plugin my company has blocked. Bug?**

That is deliberate behavior introduced in Claude Code 2.1.337. The release changed three commands to refuse options for any plugin that your organization blocks:

- `claude plugin configure`
- `claude plugin install --config`
- `/plugin install`

The first two are run from the shell, and the third is typed inside a Claude Code session. Switching from one of these commands to another won't get the options accepted, because all three apply the same refusal. The condition that triggers it is your organization's block on that particular plugin.